**Q: I hate writing rejections. What's wrong with a soft stock line like "we went with someone more experienced," even if it isn't quite the reason?**

The hiring-screener skill in Anthropic's small-business plugin forbids invented rejection reasons. It describes one as a lie the candidate can sometimes check, notes that such lies circulate in a mid-size town, and says it invites an argument the owner never needed to have. Its bad example is that kind of line sent to someone with more experience than the person hired. The skill allows two honest options. One is a true and useful reason, such as "The 608 Universal is what ruled it out for this role. If you get it, send me a note." The other is no reason at all, delivered kindly.